**Application ID URIs as a fix for AADSTS9010010**

The Application ID URIs of an API in Microsoft Entra ID offer a second way to resolve error `AADSTS9010010` for a Claude Desktop managed MCP server, besides **Omit resource parameter**. Add the URL that Claude Desktop sends as the OAuth `resource` parameter to that list. The URL comes from the `resource` field of the server's protected-resource metadata, and Claude Desktop appends a trailing slash when the field is only an origin. Entra ID doesn't accept a URI ending in a slash, so this fix is unavailable for such URLs.